**No closing a task while tests fail**

To stop Claude Code tasks from closing on a broken test suite, run the tests at completion time and block on failure. The bash script below gets the task title through `jq -r '.task_subject'`, includes it in a stderr message when `npm test` fails, and uses `exit 2` so the model gets that feedback and the task stays uncompleted. Success falls through to `exit 0`. It belongs on the `TaskCompleted` event as a command hook.

```bash
#!/bin/bash
INPUT=$(cat)
TASK_SUBJECT=$(echo "$INPUT" | jq -r '.task_subject')

if ! npm test 2>&1; then
  echo "Tests not passing. Fix failing tests before completing: $TASK_SUBJECT" >&2
  exit 2
fi

exit 0
```